Residues 18–132 of PD-L1 (UniProt Q9NZQ7), a 115-residue construct, served as the common target when twenty-six public sequences were scored by three predictor setups: Protenix given the target's alignment, full-configuration ESMFold2 given the same alignment, and fast single-sequence ESMFold2. This is the screen laid out in `rubric.md` Part 3 of Binder Gauntlet, as used in its back-test. Anyone repeating it on a different build of these programs may see second-decimal differences, since the published values came from accelerated open builds.